Working through the Claude Academy course Building with the Claude API, a junior developer named Amara wants Claude to run Python on her data. She expects to have to write the code that runs it herself, and cannot work out what belongs in the request.

The feature she needs is the code execution tool, which is server-based and requires no implementation from her. The course enables it by passing the predefined schema in the request's tools list. In this Python snippet, `chat` is the course's helper function and `messages` is her conversation:

```python
chat(
    messages,
    tools=[{"type": "code_execution_20250825", "name": "code_execution"}]
)
```

The `type` is `code_execution_20250825` and the `name` is `code_execution`. With that entry in place, Claude can optionally execute Python code in an isolated Docker container that has no network access.